A platform engineer operates a self-hosted runner for her company's Claude Code cloud sessions. A colleague reports that a connector he relies on is simply absent in those sessions, and no error appears anywhere on his screen.

The likely cause is the `managed-mcp.json` file on the runner host, the administrator's file that takes exclusive control of MCP servers. When a cloud session runs on a host where Claude Code can read and parse that file, Claude Code skips the claude.ai connectors and other servers that the cloud host delivers through `--mcp-config`, apart from a few exceptions. A workstation would exit with an error in that case, but the cloud session carries on, and nothing in it tells the user what was skipped.

The names are recorded elsewhere. Claude Code lists the skipped servers in a warning on its stderr, which a self-hosted runner records at the `debug` log level, so that is where she looks.